**Sometimes I want to retire a whole set of secrets in Claude Managed Agents and sometimes only one. Can I archive at either size?**

Yes, the Managed Agents API (beta) has an archive operation for each level. A vault is the container of credentials that Anthropic manages for you, and a credential is one secret within it:

```
POST /v1/vaults/{vault_id}/archive
POST /v1/vaults/{vault_id}/credentials/{credential_id}/archive
```

The first call, ArchiveVault, archives the vault. The second, ArchiveCredential, archives a single credential in that vault. Neither is the delete operation: deletion has its own endpoints, `DELETE /v1/vaults/{vault_id}` and `DELETE /v1/vaults/{vault_id}/credentials/{credential_id}`. The Python and TypeScript SDKs expose archiving as `client.beta.vaults.archive` and `client.beta.vaults.credentials.archive`.